Kenji, a Salesforce admin, gets a ticket asking him to help move Claude Desktop off Salesforce's beta MCP server (URL ending in `headless-360`, retiring March 8, 2027). He plans to forward the key he created last time and close the ticket.

The move needs a new Consumer Key, which comes from completing all of the org preparation:

1. Register Claude Desktop as an agent in Salesforce's Headless Toolkit App, choosing an agent that runs on each user's local machine, not on a provider's server. The **Redirect URL** is `http://localhost:53280/callback`.
2. Copy the agent's **Consumer Key**. A local-machine agent doesn't need the consumer secret.
3. Activate the **Salesforce** MCP server.

In a production org, Salesforce requires usage-based billing first, while a sandbox org doesn't. Kenji hands the new key to whoever edits Claude Desktop's MCP server entry, where it becomes the client ID.